**Code review dispute: should this agent use the SDK helper?**

*A teammate submitted a Claude agent with two custom tools on the Messages API and wrote the whole request loop by hand. I want to ask for the SDK helper instead. Fair, or just my taste?*

It's a fair request. For a custom-tool agent on the Messages API, the Claude SDK tool runner (beta), which drives the call-and-respond cycle automatically, is the recommended default. Your teammate's loop is justified if the agent needs human-in-the-loop approval, custom logging, or conditional execution of tools. Async tools, where a slow call is answered immediately with `status: "running"`, also justify it, because the runner doesn't support them. Check the language too, since Rust has no runner. If none of these apply, ask for the switch.